A ski equipment brand wants last winter's sizing chart out of an active Claude Enterprise project, while the project itself stays. The developer saved the chart's ID a month ago, and a designer has saved the file again since.

The project is in the new projects experience (`is_coordinated` is `true`), where each save gives a file a new ID and the previous ID returns 404. The Compliance API's Delete file endpoint deletes such an attachment when given the current ID. List project attachments supplies it:

```bash
curl --fail-with-body -sS -G \
  "https://api.anthropic.com/v1/compliance/apps/projects/$PROJECT_ID/attachments" \
  -H "x-api-key: $ANTHROPIC_COMPLIANCE_ACCESS_KEY" \
  -H "anthropic-version: 2026-10-21"
```

If the chart must be kept, export it before deleting. After Delete file succeeds, the API no longer returns the file and the stored content is then erased. Some content can remain: the file that a user uploaded to a message can outlast the project's own copy. Deleting needs `delete:compliance_user_data`.